To have the Anthropic CLI (`ant`) use Microsoft Foundry, first confirm that the installed version is 2.6.0 or later. Naming the resource in the environment through `ANTHROPIC_FOUNDRY_RESOURCE` is not enough on its own. The choice is triggered by one of three things: a key in `ANTHROPIC_FOUNDRY_API_KEY`, a token in `ANTHROPIC_FOUNDRY_AUTH_TOKEN`, or the command-line flag `--foundry-resource`.